**Porting one-turn reminders to Bedrock InvokeModel**

When a Claude application that uses one-turn system reminders moves to the InvokeModel API on Amazon Bedrock (`bedrock-runtime`), the beta opt-in changes location. Elsewhere it travels in the `anthropic-beta` header. With InvokeModel it belongs in the request body:

```json
{ "anthropic_beta": ["mid-conversation-system-clear-at-2026-08-21"] }
```

This value enables `clear_at`, the beta field that scopes a system message to the current turn. A request that sets the field but lacks the opt-in fails validation, and for the message at index 3 the error reads `messages.3.clear_at: Extra inputs are not permitted`.